# Review notes: first pull request for an Inference hooks AI security server

**Context.** Inference hooks are a Claude Enterprise feature that holds prompts and tool calls, by default, for an allow or deny verdict before Claude processes them. Developing an integration means building the AI security server that issues those verdicts. The work has three parts: the request and verdict schemas, signature verification, and operational semantics. This pull request covers only the first.

**1. Schemas: approved.** The handler parses the incoming request and replies with an allow or deny verdict.

**2. Signature verification: missing.** Requests are signed with the organization's signing secret, and the handler never checks the signature. Please add verification and plan for rotation. **Rotate secret** is an immediate cutover: the new secret is revealed once, the old one can no longer be retrieved, and no request carries both signatures. Requests signed with the previous secret can still arrive briefly afterward.

**3. Operational semantics: not addressed.** Sustained failures attributable to this server trip a circuit breaker. The server then stops being contacted, and the **Failure handling** choice applies to every inspected request. Under **Block the request**, users are blocked until the breaker resets. Any setting change after a trip, secret rotation included, ends automatic recovery, so the runbook should say to fix the server and turn **Enforce verdicts** back on.

**4. Test plan: change required.** The plan exposes a laptop through ngrok. Anthropic's network policy blocks reverse-tunnel hosts, so that test cannot work. The endpoint needs an `https://` URL on port 443, on a publicly routable host, reachable without redirects. Please deploy to a domain that the team controls.

Requesting changes on items 2, 3 and 4.